Failed builds, new releases, Sentry exceptions and crashes, employee bug reports and support tickets each have a Slack triage channel where Claude responds first. Build failures get a diagnosis and a draft pull request in #alerts-ci, releases are watched for breakage in #deploys, and dogfooding reports in #dog-fooding are investigated and tagged to an owner. First passes happen in #alerts-sentry-backend and #support. This is how Kikoff, a fintech startup helping consumers with credit building, liquidity needs and financial security, runs Claude Tag, as described in Anthropic's November 2026 guide for startups.